**We use Claude in Slack. It joined our big channel without saying hello, and one of its messages now says "Edited". Is something wrong? Also, can it remove a canvas?**

Nothing is wrong. The Claude Code 2.1.299 release (October 14, 2026) listed three changes for Claude in Slack, under the label Claude Tag.

Claude began joining channels with more than 100 members quietly, with no intro message. It also changed how it corrects a message it got wrong: it edits the message in place and adds a short "Edited" note, where it used to strike through the old text.

As for canvases, Claude gained the ability to delete a canvas that it created in a channel when someone asks it to.